Losing the result of an MCP Task (a long MCP call in a Claude Managed Agents beta session with async tools) is avoidable, with a different precaution per platform. First-party Claude Managed Agents users begin long tasks in a new session, as the risk appears once a session is several days old. Claude Platform on AWS users send a `user.message` within 6 hours of the last user event and run the task on the primary thread. Both precautions guard against the session going idle with an error because it requires reauthentication.